The owner of a small translation agency on Zoho Books notices that Claude labels his monthly figure "invoiced revenue" and asks why it is not profit and loss.

According to the business-pulse skill in Anthropic's Small Business plugin, Zoho Books exposes no P&L report endpoint. Month-to-date revenue therefore comes from `list_invoices` with `date_start`/`date_end` for the month and `response_option=3`, which returns the count and the summed `total`. The skill tells Claude to say that this is invoiced revenue, not a P&L.

The same tool supplies his receivables. Outstanding receivables use `status=unpaid` with `response_option=3`, giving the summed `balance`. Aging uses `status=overdue` sorted by `due_date`; each item carries `due_days` (for example "Overdue by 323 days"), `customer_name`, `balance` and `email`, and Claude has to bucket them by due date itself.